Expect to rebuild access and configuration after leaving an existing Anthropic organization for Claude Models on Google Cloud (Anthropic managed). Callers who used API keys get access through IAM roles granted on the Google Cloud project, so no new keys are created. Neither the old workspaces nor the old Claude Console settings carry over, and the workspaces have to be recreated. A zero data retention (ZDR) arrangement held by the earlier organization doesn't follow either; asking for one means contacting the Anthropic account representative.